Five credentials for a bot, two for user-level messaging: that is the difference a developer meets when setting up Zoom chat integrations. Both routes require a Client ID and a Client Secret. The Chatbot API route adds three more values, the Bot JID, the Secret Token and the Account ID, while the Team Chat API checklist stops at the first pair. These counts follow the checklists in `build-zoom-team-chat-app`, a skill in the partner-built Zoom plugin for Claude.